Delegation can happen in a Claude Agent SDK application even when its developer has not defined a single subagent. At any point, Claude is able to use the Agent tool to hand a focused subtask to a separate agent instance that comes built in. That ready-made instance is the `general-purpose` subagent, one of three routes to subagents alongside programmatic definitions and markdown files in `.claude/agents/` directories.